**Client authentication history: which endpoints it covers**

**Client authentication history**, found with your OAuth app in the Claude Console, names the failed check behind an `invalid_client` error from the token and pushed authorization request (PAR) endpoints of Claude Platform OAuth (beta). That error means the client ID is unknown or the client assertion, the JWT your identity provider signs, failed a claims check. Revocation calls are not recorded there. After `invalid_client` from the revocation endpoint, compare your assertion with the required client assertion claims by hand.